"Using LLMs to secure source code," Anthropic's guide to securing code with Claude Opus, cites a pentester whose model-generated patches were inconsistent, some good and some bad. That changed when the harness instructed the model to validate each patch by re-running the proof of concept (the working demonstration of the exploit) against the patched code. Given this feedback to iterate against, the model produced markedly better patches: the guide reports that patch quality jumped, which saved time on human review.